`inferenceGatewayAutoModeServerChecks` set to on changes what Claude Desktop on third-party (3P) sends to your LLM gateway. Auto requests, and Manual requests from the Claude tab, then carry an `anthropic-beta` value and `safeguards`. The `safeguards` content is session details such as rules, folder paths and a user name, sent so that the provider can check risky actions. The key is available since version 4.16336.0 and is deprecated in favor of **Allow Auto mode**.